**GKE command to get the address I'm supposed to block for self-hosted Claude Managed Agents sandboxes?**

Run this with your cluster's name in place of `my-cluster`:

```bash
gcloud container clusters describe my-cluster --format 'value(endpoint)'
```

It prints the cluster's API endpoint. That endpoint usually has a public address, so sandboxes allowed onto the public internet could reach it. List it under `egress.clusterCIDRs` when you install the sandboxes chart:

```yaml
egress:
  mode: publicInternet
  clusterCIDRs:
    - 203.0.113.10/32
```

The chart already blocks `10.0.0.0/8`, `172.16.0.0/12`, `192.168.0.0/16`, and `100.64.0.0/10`; list any pod, service, or node range outside those four as well. In `publicInternet` mode, sandbox code can still send any data it can read to the internet, so choose a narrower mode before installing if agents handle sensitive data or untrusted content.